**Q: Main topics of the Cherny and Fang DoorDash interview?**

Anthropic's introduction to the Office Hours Q&A "Building the case for leaders who ship with DoorDash" named three. Boris Cherny, creator of Claude Code, and Andy Fang, DoorDash's co-founder and CTO, discussed giving everyone tokens to experiment, landing projects in 3 to 5x less time, and why leaders have to play with the tools themselves. The first topic refers to the token budgets that DoorDash gave staff for exploring coding agents. The third matches Fang's own story, since the introduction also noted that he was shipping production code again for the first time since the dorm room.